**Best way to get my Claude Code plugin out to other teams?**

Use a plugin marketplace. In Claude Code, a marketplace is a catalog: it lists plugins and records where each one can be fetched, and it is the route for distributing plugins across teams. (A plugin is an installable bundle of skills, hooks, subagents and MCP servers.) For the people on the receiving end there are two steps. They add the marketplace a single time, and from then on they install plugins from it by name. Adding isn't repeated per plugin, so a team that already has your marketplace only needs the name of the one it wants.